**Correcting a cost spreadsheet for a four-request Claude agent turn**

A developer models the cost of a travel-planning agent on the Claude API. The agent uses thinking, the feature in which Claude reasons before answering, and makes three tool calls per question. Three calls plus the final answer make four requests, and all four belong to one assistant turn.

The first draft of the spreadsheet counts input as the prompt plus the tool calls and results so far. It has two errors.

*Error one: earlier thinking is missing from the input column.* Reasoning that Claude produced in earlier requests of the turn stays in the context and is billed as input on the requests after it. With T1, T2 and T3 as the thinking from the first three requests, the column needs these additions:

| Request | Earlier thinking counted as input |
| --- | --- |
| 1 | None |
| 2 | T1 |
| 3 | T1 + T2 |
| 4 | T1 + T2 + T3 |

Some terms can be zero. A request that only processes tool results can skip thinking at any effort level, and the first request after user input typically has most of the reasoning. T1 is therefore usually the largest term, and it appears in three rows.

Switching models does not remove these rows. Every Claude model retains the current turn's earlier thinking during a tool loop.

*Error two: `max_tokens` is used as the ceiling for the question.* That limit is applied to each of the four requests separately, so it cannot serve as the upper bound for the turn. The feature that addresses the turn as a whole is a task budget, which gives Claude a target for it.

The corrected sheet has one row per request, with the turn's accumulated thinking included in each row's input.